**Hiding expected denials in the Claude Code sandbox**

Some tools touch a path such as `/etc/hosts` each time they start, and the Claude Code sandbox refuses them. When that refusal is expected, you can keep it out of the violation reports and out of Claude's view without loosening the sandbox at all. The command is blocked from the path exactly as before, and the only thing that disappears is the report of it. Claude Code provides the `sandbox.ignoreViolations` setting for this purpose.